Code that reads a group listing from the Claude API finds the groups themselves, a true-or-false flag about remaining records, and a token for the following page, all at the top level of the JSON body. For List Compliance Groups (`GET /v1/compliance/groups`), the array of group objects is named `data`, the boolean is `has_more`, and the token, a string that may be null, is `next_page`.